**Is the resource ID enough on its own?**

*Quick one: for Get Session Resource in the Claude API's Managed Agents beta, can I pass only the resource ID, or put the IDs in a query string?*

You need both IDs, and both go in the URL path. The endpoint has two path parameters, each a string: `session_id` names the session, and `resource_id` names the resource you want from it. They fill the two placeholders in `GET /v1/sessions/{session_id}/resources/{resource_id}`. With shell variables the address on the direct Claude API looks like this:

```
https://api.anthropic.com/v1/sessions/$SESSION_ID/resources/$RESOURCE_ID
```

So keep the session's ID alongside the resource's ID whenever you plan to fetch it later.